A triage script at a hotel-concierge startup opens a bug ticket whenever a Claude API response mentions a mismatch in replayed reasoning. The backlog now holds hundreds of tickets, most from chats that moved between Claude models.

The script is merging two checks that preserved thinking runs on replayed `thinking` blocks:

- `model_binding_mismatch` belongs to the model check: the model now answering cannot read a block produced by another model. It is expected after a switch and is not billed.
- `prefix_binding_mismatch` belongs to the prefix check: something in the conversation before the block has changed.

Only the second entry is a finding about the harness, meaning the application code that builds each request. The script should file tickets for `prefix_binding_mismatch` alone. It also needs the beta `thinking-binding-controls-2026-08-01`; without it the response has no `input_transformations` and drops are silent.